Email message history and work item message history in Zoom Contact Center are read with one shared OAuth scope, `contact_center:read:engagement_log:admin`, according to the granular scopes reference of the Zoom plugin for Claude. Listing message history through the plain "List message history" endpoint is mapped elsewhere, to `contact_center:read:messaging:admin`. An app that also sends messages needs the write action on that same resource, `contact_center:write:messaging:admin`.